**Q: I'm new to building on AI models. Should I design for what they can do today? How does a company like Ramp think about it?**

Ramp aims a few months ahead. Its CTO, Rahul Sengottuvelu, said on Office Hours with Boris Cherny: "We've tried to build for what comes three to six months down the line, because when you're building for what's available today, it might already be too late by the time you ship." His reasoning is about timing, since a product designed for present capabilities may arrive too late. Building with future models in mind was one topic of that episode, which also featured Ramp Staff Software Engineer Austin Ray.